**Decision guide: locating Windows-only and Custom UI interfaces in the Zoom Windows Meeting SDK**

Interfaces for Windows-specific features and for Custom UI appear in more than one branch of the Zoom Windows Meeting SDK's tree of singletons. This guide sorts them according to the singleton hierarchy document in the partner-built Zoom plugin from Anthropic's knowledge-work-plugins repository.

**If the object is a video container, share render or immersive container for Custom UI Mode,** start at `ICustomizedUIMgr`, a Level 1 service separate from the meeting service. Its Level 2 objects are `ICustomizedVideoContainer`, `ICustomizedShareRender` and `ICustomizedImmersiveContainer`, and all three are factory-created.

**If the need is annotation in a Custom UI,** start at `IMeetingService`. Take the Windows-only `IAnnotationController`, whose getter is `GetAnnotationController()`, and continue to its Level 3 child `ICustomizedAnnotationController`.

**If the need is `ICustomImmersivePreLayoutHelper`,** the root is again `IMeetingService`. The helper sits at Level 3 beneath `ICustomImmersiveController`. That controller and the annotation controller are the only two Windows-only controllers with children.

**If the target is another Windows-only controller,** it is a leaf, with nothing beneath it, one step below `IMeetingService` and guarded by `#if defined(WIN32)`. `IMeetingUIController`, obtained with `GetUIController()`, controls the SDK's UI window and toolbar customization. The same group includes `IMeetingWhiteboardController`, `IMeetingDocsController`, `IMeetingPollingController`, `IEmojiReactionController`, `IClosedCaptionController`, `IMeetingSignInterpretationController`, `IMeetingH323Helper`, `IMeetingPhoneHelper`, `IMeetingRemoteController`, `IMeetingRemoteSupportController`, `IZoomRealNameAuthMeetingHelper`, `IMeetingAANController`, `IMeetingIndicatorController` and `IMeetingProductionStudioController`.